On his first morning at a new job, Tomás, a backend developer, is told to get his coding assistant talking to the system where the team keeps its packages and builds. That system is the JFrog Platform, his assistant is Claude Code, and he needs to know what to type.

One command installs the official JFrog plugin in Claude Code:

```
claude plugin install jfrog@claude-plugins-official
```

The identifier in the command is `jfrog@claude-plugins-official`, and Tomás should type it exactly that way. The plugin is made by JFrog and connects Claude Code to a JFrog Platform.

Installation is the first of two steps, because the plugin also has to be authenticated. Once both are done, Tomás works with Claude Code in natural language as usual. He could try one of the listing's sample prompts, such as "Which MCP am I allowed to install?"